# Troubleshooting: "Connection to server failed" in Claude Desktop

**Applies to:** connectors in Claude for Government, which link Claude to an MCP (Model Context Protocol) server added by a tenant administrator or organization owner.

**Symptom:** A member clicks **Connect** in Claude Desktop and sees "Connection to server failed. You can try again."

**Check these three things first.** Other causes exist, but these come first, and each leaves its evidence in a known place.

| Check | Where a failure shows up |
|---|---|
| The member's device can reach the server's address | The member's `main.log` |
| The app you registered lists the redirect URI | The sign-in provider's own error page, in the member's browser |
| No other program is using the callback port | The member's `main.log` |

**If the member saw the provider's error page in the browser:** look at the app's registration. A connector that uses **OAuth (pre-registered app)** needs Claude Desktop's redirect URI listed with the sign-in provider:

```
http://127.0.0.1:53280/callback
```

The registration and the connector wizard have to agree. Where the registration names some other port, **Callback port** in the wizard must carry that port, and where it names `localhost`, **Callback host** must be set to match.

**If no provider error page appeared:** ask for the member's `main.log`, which records the reason when the server's address is unreachable or the callback port is occupied. Reachability is a matter of the member's own device, because Claude Desktop connects to the server directly from there. For a port conflict, find out which other program on the device is using the callback port.